# Comparison: `allowManagedModsOnly` and `forceHotReloadPrompt` on a dev-mods folder

Claude Code's built-in `sec-default` mod accepts four administrator options in managed settings, at `pluginConfigs` → `"cc-plugin-sec-default@builtin"` → `options`. They are `allowManagedModsOnly`, `forceHotReloadPrompt`, `allowModsToOverrideDenyRules` and `allowModsToWriteUserSettings`. The first two both act on a dev-mods folder, and they act differently. A session's dev-mods folder is `dev-mods/<session id>` under the config home.

| | `allowManagedModsOnly` | `forceHotReloadPrompt` |
| --- | --- | --- |
| Aim | Only the organization's deployed mods and the built-in ones load | An organization that keeps mods also keeps a question before Claude's mods turn on |
| A plugin in dev-mods | Refused whole | The person is asked as it loads, in any mode |
| A plugin with no hooks module | Passes outside dev-mods, as does a module that scans empty, since neither has a hook or a `$` | Asked about when it sits in the session's folder |

A whole refusal under `allowManagedModsOnly` reaches command hooks, MCP and LSP servers, skills, commands, agents, output styles, themes, monitors, settings and `bin/`. The exception is a monitor armed before a later refusal, which keeps running.

`forceHotReloadPrompt` closes a gap that depends on mode: in bypass, and in auto while its classifier runs, mods written by Claude would otherwise load with no one asked. A mid-session change to it applies at the next load that judges the plugin.

Its refusal depends on whether someone answers. Under `claude -p`, before a session is bound, after a rejected or dismissed question, or when the `sec-default` hook fails, the mod stays out with `nobody answered the question about it (forceHotReloadPrompt); <plugin> was not loaded`, and nothing is stored. When a start's first load preceded the binding of a session, the engine judges the plugin again afterwards and the person gets the question.